A platform developer has one Claude model available under three different identifiers: an ARN for reserved Amazon Bedrock capacity, an on-demand Bedrock ID, and the plain Anthropic API name. He'd like developers to pick a single entry and never see the difference.

In the Claude apps gateway's `gateway.yaml`, a `models:` entry has an `upstream_model:` map for this. Its keys are the `name:` values of the upstreams, and its values are the ID each upstream should receive:

```yaml
models:
  - id: claude-opus-4-8
    label: Claude Opus 4.8
    upstream_model:
      bedrock-pt: arn:aws:bedrock:us-east-1:111111111111:provisioned-model/abcdef
      bedrock-od: us.anthropic.claude-opus-4-8
      anthropic-fallback: claude-opus-4-8
```

Here `bedrock-pt`, `bedrock-od`, and `anthropic-fallback` are names he gave to entries under `upstreams`. Keying on the name rather than the provider lets two Bedrock upstreams receive different IDs for Claude Opus 4.8.